**The two forms of `end-run`**

The `end-run` command of `cma-server sched` takes the place of `runs` in the listing command on a self-hosted Claude Managed Agents server. `end-run <session-id> <run-id>` ends one dynamic workflow run (beta), and `end-run <session-id> --all` ends all of a session's runs. On Kubernetes (use the earlier object names if the server values file sets `earlierNames: true`):

```bash
kubectl -n cma-server exec deployment/cma-server -- /usr/local/bin/cma-server sched -config /etc/cma-server/config.yaml end-run <session-id> <run-id>
```

An ended run can't be resumed. The session's agent can still start another unless you archive the session, after saving any files you need.